**Q: On reconnect, the history shows a custom tool call with no result. Safe to run it?**

Not from the history alone. In Claude Managed Agents (beta), a custom tool is one your client executes and answers with a result event, `BetaManagedAgentsUserCustomToolResultEventParams` in the C# SDK. A call can lack a result for two reasons: you never ran it, or you ran it and the result failed to send. Both look the same in the session history, as a call still waiting. The rule is to never start a call twice, so the client needs its own durable record of which call IDs it has started. Check that record first. If the call is in it, resend the saved output or report an error result, and don't execute the tool again.